Before her team adopts a Claude add-on, Priya, who leads a small group of web developers, likes to write down the exact name of every action it exposes so that colleagues recognize them. This week the add-on is the one that connects Claude to their Mac documentation browser.

That add-on is the Dash plugin in the Claude marketplace, which works with Dash, the macOS API documentation browser. Its listing names four tools:

```
list_installed_docsets
search_documentation
load_documentation_page
enable_docset_fts
```

The names line up with the abilities in the plugin's description: listing installed docsets (the documentation sets in Dash), searching across documentation and code snippets, loading full documentation pages, and enabling full-text search for specific docsets. Priya's note therefore has four entries, and the last, `enable_docset_fts`, corresponds to turning on full-text search for a particular docset.